**Checklist for getting past a thinking prefix mismatch without editing history**

*I'd rather not cut blocks out of stored Claude API transcripts. What has to be in the request instead?*

Two things: the `thinking-binding-controls-2026-08-01` beta header, and `thinking.block_binding.prefix_mismatch_behavior` set to `"drop_block"`.

```json
{
  "thinking": {
    "type": "adaptive",
    "block_binding": {"prefix_mismatch_behavior": "drop_block"}
  }
}
```

With both present, a conversation that failed with "The block is bound to a different conversation" can continue. Send the pair on the retry and keep sending it on every later request in that conversation.

Check the thinking type as well. On Claude Sonnet 5.5 and Claude Haiku 5.5, `block_binding` works only with `thinking: {"type": "adaptive"}`, as shown above. Omitting the header returns a 400 ending in `block_binding: Extra inputs are not permitted`.